**Trivago in the Claude marketplace**

Trivago is one of the listings in the Claude marketplace on claude.com, and it can be added to Claude through the listing's "Add to Claude" link. Its purpose is hotel search. The listing describes it as a way to use trivago's metasearch to find a hotel and compare prices from multiple providers. Metasearch here means that one search brings together offers from several booking sites.

The component behind the listing is the trivago MCP server. A user searches it with two kinds of detail: travel dates and a location. Hotels are covered, and so are other accommodations. The location can be as broad as a country or a city, or as narrow as a specific venue, a landmark or another point of interest.

From the details that the user provides, the trivago MCP server returns tailored hotel options. The results carry prices from multiple booking sites, which is what makes comparison possible. They also include photos, key accommodation details and links to learn more.

The listing sums up the server in its own words, saying that it "gives AI assistants an efficient way to help users find the right stay at the right price." That sentence is the listing's claim about the product, and it refers to AI assistants generally.